**Q: Beacon is internal to Block. How does Claude know how to write code for it?**

Block's engineers built a system that teaches it. According to Anthropic's case study on Block, an MCP server teaches the LLMs on Databricks, Claude included, how to write code for Beacon, an internal Block service, and how to submit that code. MCP is what codename goose, Block's open source AI agent, uses to connect to different systems. The use case is data feature engineering: Block's machine learning engineers can create sophisticated data features without deep knowledge of the company's backend systems.